Does the model finish what it was asked to do? That question about task completion outweighed public benchmarks, which served only as a reference point, in one enterprise model evaluation. The testers also looked at how models planned, how they sequenced to-do items, how they called tools, and whether an error led to an alternative path or a stall. The evaluation covered multiple models and was run by LG CNS, the IT services arm of LG Group, which selected Claude.